Generic answers from an AI are usually a sign that it lacks context about the scientist's work. Learning which information makes an AI helpful, and how to carry that information from one session to the next, is the subject of "Give AI the context and goals it needs", a section of the Claude Academy course AI Fluency for Scientists (beta).